Suppose an RBAC Group in a Claude Enterprise organization already has its own installation setting of `required` for an organization-owned Plugin, and a script sends `required` for that group again. Nothing changes. The same holds for the `organization` target when the repeated value is one the organization already holds itself rather than one inherited from the marketplace default. This is how the Claude Plugins API's Set Plugin Installation Setting endpoint, `POST /v1/organizations/plugins/{plugin_id}/installation_settings/{target}`, treats such a write.